**MCP installation scopes in Claude Code**

An installation scope is the level at which Claude Code records a Model Context Protocol (MCP) server, the kind of server that gives Claude Code access to external tools, databases and APIs. There are three scopes: local, project and user. The scope decides two things: which projects the server loads in, and whether its configuration is shared with your team. Apart from these three, administrators can deploy or provide MCP servers for every user through managed configuration.